If several clusters or hosts use the same credential on a Claude Enterprise MCP tunnel and that credential is revoked after a leak, all of them lose their connection, and each one comes back only with a new token. This is the effect of revoking a connect token. The token's existing connections may not have closed yet, and the leak response doesn't wait for them: after a successful revoke, the next step starts at once.